# Troubleshooting the computer toolset (Anthropic Python and TypeScript SDKs)

The computer toolset is the beta SDK class for computer use, the feature that lets Claude drive a desktop through screenshots while your program performs the actions. You subclass it, write a method for each action you need, and it generates the `tools` entry.

**The class isn't available in your Python project.**
Look at the installed SDK version. The computer toolset needs 1.12.0 or later in Python.

**The toolset doesn't work on your cloud platform.**
As of October 2026, the Claude API and Claude Models on Google Cloud (Google managed) offer this toolset. On Amazon Bedrock, Microsoft Foundry or Claude Platform on AWS you have the earlier beta tool versions. Send the different `tools` entry that they take, plus a beta header, the request header that enables a beta feature.

**An action you expected is never used.**
Check whether your subclass has a method for it. The class reports every unimplemented action to the API as disabled, so add the method if the task calls for it.

**Actions are refused although you meant to allow them.**
Inspect what your `confirm` function returns. You pass `confirm` when creating the instance, and the SDK calls it before every action. Only `True` allows the action. Anything else counts as a refusal, and Claude hears that a person turned the action down.

**Later steps cost more than early ones.**
This is expected, because all screenshots remain in the conversation. If the software offers an API, a command line or an MCP server (a service exposing its functions to Claude as tools), switch to that interface.